**Q: I thought every MCP event webhook had to expire and be refreshed forever. Is there really no permanent option?**

There is one, at the server's discretion. SEP-3415, the MCP Events Extension (created 2026-10-05, Final), lets a client send `ttlMs: null` as its TTL suggestion, and the server may grant that as no expiry. The server's grant is authoritative, so you might receive a finite lifetime anyway.

A server that grants no expiry takes on real obligations: durable state, failure-based collection of subscriptions, and no expectation that the client will ever unsubscribe.

The proposal offers this explicitly because a one-year TTL is practically unlimited anyway. Naming the no-expiry case lets the specification attach those obligations to the server that grants it.